The delete endpoint of the Spend Limits API, `DELETE /v1/organizations/spend_limits/{spend_limit_id}`, clears a per-user override, the cap assigned to one Claude Enterprise member. It needs an Enterprise Admin API key with the `write:spend_limits` scope. After the call, the member is governed by whatever the hierarchy supplies: a group, seat-tier or organization default. The risk is that the hierarchy may supply nothing. If no level has a default, the deletion leaves the member unlimited, so removing an override can loosen spending control.